**Which rewrites avoid the auto mode denial**

A platform lead, Daniel, wants to ship a shell script that tidies commands and file edits before Claude Code runs them. His team uses auto mode, and he worries that every rewrite will trigger "a hook changed this call's input after auto mode reviewed it".

A `PreToolUse` hook of the `command` kind, meaning a shell command that runs before each tool call, fits this job. In interactive terminal and VS Code sessions on a direct connection to the Anthropic API, a `command` hook defined in settings or in a plugin's hooks file can change Bash, PowerShell, Monitor, Edit, Write, and NotebookEdit calls through `updatedInput` without that denial.

Daniel should still expect it sometimes. It can appear, for example, when any hook changed an earlier call in the same Claude response, or when a Bash command asks to run outside the sandbox.